**Q: Checking before I reuse it: meetings made with `MeetingManager.createScheduledMeeting` have a waiting room on and record to the cloud, yes?**

Yes on both counts. In the `MeetingManager` class from the partner-built Zoom plugin's meeting-lifecycle example, `createScheduledMeeting(topic, startTime, duration = 60)` builds this request body:

```javascript
const meetingData = {
  topic,
  type: 2,
  start_time: startTime,
  duration,
  settings: {
    join_before_host: false,
    waiting_room: true,
    auto_recording: 'cloud'
  }
};
```

`type: 2` makes it a scheduled meeting with a fixed date and time. The three settings are hard-coded: `join_before_host: false`, `waiting_room: true` and `auto_recording: 'cloud'`. Only the topic, start time and duration come from arguments, and `duration` defaults to 60 when omitted. The example's usage passes `'Team Standup'`, `'2025-03-15T10:00:00Z'` and `30`.